**Generating the configuration from a template**

Elena, a platform engineer, produces every device setting from templates in version control and doesn't want to click through a window to export a file. She has filled in the workspace and credential keys for Claude Desktop on 3P (19.9903.0 or later) and wonders what a hand-written configuration for Claude Platform on AWS still lacks.

She also sets `inferenceProvider` to `anthropicAws`, and sets `inferenceCredentialKind` to match the authentication method:

- `interactive` selects AWS sign-in through IAM Identity Center.
- `vendor-profile` selects an AWS profile.
- `static` selects an API key.
- `helper-script` selects a helper script that prints the key.

AWS sign-in and AWS profiles also need `inferenceModels`, because with those methods the administrator lists the models, using Claude API model IDs such as `claude-sonnet-5-5`. Elena's developers use named AWS CLI profiles, so her template sets `vendor-profile` and includes `inferenceModels`.